A bootstrap endpoint supplies Claude for M365 with a gateway token that the add-in fetches repeatedly. The fetch happens each time the add-in loads, shortly before any expiry that the endpoint declares and then at growing intervals while that fetch fails, and after the gateway rejects a request as unauthorized. A gateway token or API key that an administrator configures directly behaves differently: the add-in holds it until the administrator changes it.